**Am I right that the time of an external storage bucket's last check comes back from Anthropic's Terraform provider as an RFC 3339 string?**

Yes. The `anthropic_beta_external_storage` data source in the Anthropic Terraform provider exposes it as `last_checked_at`, a read-only String giving when the bucket's latest recorded check ran, in RFC 3339. You will find the attribute in three nested schemas: `status.active`, `status.available` and `status.draining`. Alongside it sits the Boolean `healthy`, which holds that same check's outcome. Because `healthy` can remain `true` after the bucket has stopped working, it shouldn't be used for monitoring.